A comment left on a design that doesn't show up on the page can still be read: open the comments view and it is visible there. This happens occasionally with inline comments, which are comments left on a design to refine it. The behavior is a known limitation of Claude Design, the Claude feature for creating designs, interactive prototypes and one-pagers by chat, and it goes by the name comment persistence.